**My manager asked why our untagged bucket isn't empty when people are careful about tagging chats. What else could be in there?**

Several kinds of usage get a `null` `tags.claude_apps` value (the chat and session tag field) in Usage and Cost Analytics API reports by project and project tag (beta, header `analytics-usage-cost-2026-08-24`), however careful members are:

- Usage from apps where members can't set tags
- Usage that occurred in a project but has no project recorded
- Some usage in a tagged chat or session, because the app didn't send the tag with it
- Part of each claude.ai Research run's cost, even when the chat has a tag

These rows are expected, including when the tag is required.